Sofia has a large refactor that splits naturally into backend, frontend, and test changes, and doing them one after another feels slow. Her colleague Ben has a different headache: four unrelated jobs open in four terminal windows, and he keeps losing track of them.

Claude Code has a separate answer for each of them. Sofia can spawn multiple Claude Code agents that work on different parts of one task at the same time. A lead agent coordinates the effort, assigns the subtasks, and merges the results.

Ben wants several full sessions running in parallel with a single place to watch them, so he uses background agents, which let him follow those sessions from one screen.